Grace, a DevOps engineer, already has a shell script that rejects risky commands and writes a log line. She wants Claude Code to consult it before tool calls and would rather not rewrite it in JavaScript.

A settings hook fits better than a mod here. A settings hook is a shell command, HTTP request, or prompt that Claude Code runs on a lifecycle event, and you write it as a script plus a `settings.json` entry. It can decide whether a tool call or prompt goes ahead, change a tool call's arguments and result, and add context for Claude. Pick it when you want to block, allow, or log an event with a script you already have.

It can't draw in the interface. If Grace later wants a pane, she needs a mod, which is JavaScript or TypeScript functions that run in Claude Code's own process.